**Q: If I build the kind of app UI that opens inside Claude, I'm building something Claude-only, aren't I?**

No. Claude's interactive connectors run on MCP Apps, the open extension to the Model Context Protocol (MCP) that lets an MCP server bring its own interface into AI applications. According to Anthropic's November 10, 2026 announcement, an MCP App you build isn't limited to Claude and can run in any AI application that supports the extension. The condition is that support: the other application has to support the MCP Apps extension for your app to run there.